A Claude Code session that opens in Manual mode even though the project asks for `"bypassPermissions"` is behaving as designed. That value doesn't take effect in `.claude/settings.json` or `.claude/settings.local.json`, and Manual is the result when no other settings file defines `defaultMode`. The value `"auto"` is likewise ineffective in those two project files. Both limits concern the `permissions.defaultMode` setting, which chooses the permission mode a session starts in.